**Can you improve this prompt? "Summarize the open bugs."**

*That's all I send Claude Fable 5. The results are okay but never quite aimed right.*

State the purpose before the request. Claude Fable 5 tends to do better when the prompt gives the intent, and this template carries it:

```text
I'm working on [the larger task] for [who it's for]. They need [what the output enables]. With that in mind: [request].
```

Filled in for your case: "I'm working on the release plan for our support team. They need to know which issues customers may still hit. With that in mind: summarize the open bugs."

With the reason supplied, the model no longer has to infer what you're after and can connect the task to relevant information. This matters especially for long-running agents that draw on several workstreams.